**Tickets server and wiki server, one realm, separate scopes. What's the actual risk?**

*Both are MCP servers that our self-hosted Claude Managed Agents call.*

In a shared Keycloak realm, one of those servers can obtain a token that the other accepts. Keycloak doesn't check `resource` in the workload authorization grants that the deployment signs, and the dedicated realm is the stand-in for that check. Build two realms. Each one covers exactly one deployment's agents and one MCP server with one tenant, so a second deployment would need additional realms too.

The operator has a matching job. For the tickets realm, they list only the tickets server's full URL, and no other server may sit under that URL's path. The wiki realm gets the same treatment with its own URL.